An issued-at time set 2 hours in the past can look odd in a freshly generated token. In the Zoom plugin for Claude, the Video SDK examples do this on purpose, subtracting 7200 from the current time in seconds for `iat` while `exp` is only 10 seconds ahead. The gap between the two claims then exceeds 2 hours although the token is short-lived, which satisfies what the plugin states as Zoom's rule: `exp - iat >= 2 hours`.